**Once I've set up a product through the Print.com connector in Claude, I can send a colleague a link to it, right?**

Right. The Print.com connector for Claude can generate a shareable selector URL, which is a link for a product that you have configured. It is the same link that the Print.com website uses, and Print.com intends it for passing to a colleague or a customer. The feature is listed as "Shareable product links," and the connector's tools include one named `get_product_share_url`.